`insert_text` and `insert_line` are the fields that drive the `insert` command of the Claude API memory tool. The first holds the new text, and the second is the line after which that text goes in the file at `path`. A value of `0` puts the text at the beginning of the file.

```json
{
  "command": "insert",
  "path": "/memories/todo.txt",
  "insert_line": 2,
  "insert_text": "- Review memory tool documentation\n"
}
```

Here the new item lands after line 2. The tool is client-side, so your application makes the change, and the recommended success string is `The file {path} has been edited.`